**`server_tools.code_execution` and `server_tools.web_search`**

`items.capabilities.server_tools.code_execution` and `items.capabilities.server_tools.web_search` are nested attributes of the `anthropic_models` data source in the Anthropic Terraform provider. Each holds a read-only Boolean, `supported`, covering the code execution tool and the web search tool respectively. The value is true when the model supports at least one version of that tool, which does not necessarily mean every version.

```text
items.capabilities.server_tools.code_execution.supported   (Boolean)
items.capabilities.server_tools.web_search.supported       (Boolean)
```